Reviewers of a Skill for Claude need evidence from three situations: requests that ought to activate it, requests that ought to leave it inactive, and ambiguous requests at the edge. Between 3 and 5 representative queries per Skill, spread over those situations, is the recommended amount. Organizations that govern Agent Skills should require authors to hand in this collection, known as the Skill's evaluation suite.